Split a Claude Messages API prompt in two: a leading part that reads the same in every request that should share a cache, and a trailing part that varies, such as a timestamp, per-request context or the message just received. The boundary between the two is where prompt caching should be anchored, on the final block of the leading part and not on anything in the trailing part. That final static block is the one to mark with `cache_control`.